**Weeks can pass between approving an Agent Skill and actually shipping it. Is there a standard way to confirm that nothing changed in the gap?**

Use checksums, at two points in time. Once a Skill passes review, compute a checksum of it, which is a fingerprint of the reviewed content. At deployment time, verify the Skill you are about to ship against that checksum. A match tells you that the files going out are the ones the reviewers examined. A mismatch means that the content differs from what was approved, and changed content should be treated as a new deployment needing a full security review.

This practice is called integrity verification. It is paired with signed commits in the Skill repository, which ensure provenance.